**Getting a corrected answer in a muted thread**

Suppose Claude gave a bad answer in Slack, someone pressed the thumbs-down button, and Claude Tag muted the thread so that Claude stopped posting. To receive a better answer, write an @-mention to Claude in the same thread that says what was wrong; the mention lifts the mute as well. Any new request addressed to Claude by @-mention there has the same unmuting effect. For bringing Claude back without asking anything yet, the command to send in the thread is `@Claude !unmute`.